**Q: "Executed on tab_id" in the browser tool's footer: is that always the active tab?**

No. The `Tab Context` footer is text the API appends to browser use tool (`browser_toolset_20260801`) results, rendered from the `browser_state` block in which your application lists open tabs. Its `Executed on` line identifies the tab where the call actually ran, and two rules decide it. If Claude's call had a `tab_id` in its input, that value is shown. If the input had no `tab_id`, the line falls back to the active tab.

Suppose `tab-1` is marked `"active": true` but the call's input specified `tab-2`. The footer reads `- Executed on tab_id: tab-2`. Without a `tab_id` in the input, it would read `- Executed on tab_id: tab-1`.